# Code review: porting a workspace rename to Google Cloud (Anthropic managed)

A pull request adapts a script that renames a Claude workspace through the Update Workspace endpoint. The target is Google Cloud (Anthropic managed). The submitted version reads:

```bash
curl https://claude.googleapis.com/v1/organizations/workspaces/$WORKSPACE_ID \
    -H 'Content-Type: application/json' \
    -H 'anthropic-version: 2026-10-21' \
    -H "Authorization: Bearer $ANTHROPIC_API_KEY" \
    -H "anthropic-workspace-id: $ANTHROPIC_AWS_WORKSPACE_ID" \
    -d '{"name": "Workspace Name"}'
```

**The URL is incomplete.** Swapping the hostname to `claude.googleapis.com` is only the first part of the change. Between the host and the usual `/v1/organizations/workspaces/{workspace_id}` path, the Google Cloud URL names the project, then the `global` location, then `claudeOrganization/invoke`. The finished address contains `/v1/` twice, and that is correct.

**The credential comes from another platform.** `$ANTHROPIC_API_KEY` is what the `api.anthropic.com` example puts in the Bearer header. Anthropic's Google Cloud example uses the same header with a Google application-default access token, printed by `gcloud auth application-default print-access-token`.

**One header was copied from the AWS script.** `anthropic-workspace-id` is sent in the Claude Platform on AWS example, alongside the workspace ID in the path. Neither the Google Cloud example nor the `api.anthropic.com` example includes it, so remove the line.

The reviewer's corrected version:

```bash
curl https://claude.googleapis.com/v1/projects/$ANTHROPIC_GOOGLE_CLOUD_PROJECT/locations/global/claudeOrganization/invoke/v1/organizations/workspaces/$WORKSPACE_ID \
    -H 'Content-Type: application/json' \
    -H 'anthropic-version: 2026-10-21' \
    -H "Authorization: Bearer $(gcloud auth application-default print-access-token)" \
    -d '{"name": "Workspace Name"}'
```

The `Content-Type` and `anthropic-version` lines needed no edits. The body is also valid, since `name` is an optional string of 1 to 255 characters.